Before writing any code, an intern at a museum lists the steps for an audio-guide script generator. Step one on the list reads "register an app so Anthropic can authorize us." The museum will call Claude from its own server, with its own organization's credentials, and no visitor will connect a Claude account.

That step can be crossed out. Calling Claude for your own product with your own organization's credentials requires no OAuth app; regular Claude API authentication covers it.

An OAuth app belongs to Claude Platform OAuth, a beta service for cases where other people approve something with their Claude account. Examples are Signing in with Claude, where users log in to a product that way, and Linked billing, where customers pay for usage through their own Claude organization. The museum's generator does neither.